**What goes into the long version of the anti-density prompt?**

*I've seen "Please remove all mannered prose" for Claude Fable 5.1. Apparently there's a fuller instruction. What does it argue?*

Anthropic's full prompt for dense Claude Fable 5.1 prose begins with a definition: mannered prose substitutes metaphor and flourish for direct statement. Paired examples follow, setting "a dial worth turning" against the plain "a parameter worth varying," and "this point earns its keep" against "this point still matters."

Next come the reasons. Such phrases display the writer, they make the reader work harder, and they are imprecise because metaphors bring connotations the writer did not choose and cannot control. It closes with: "The fix is to say what you mean. When a literal phrase is available, use it."

Put it in a user message if you can, or in the system prompt.